`content_block_delta` is the event in a Claude Messages API stream that updates a content block. Each one holds an `index`, which identifies the `content` block being changed, and a `delta` object with its own type. For a `text` block, the delta type is `text_delta` and the new fragment is in the `text` field. The fragment below is aimed at the block at index 0:

```sse
event: content_block_delta
data: {"type": "content_block_delta","index": 0,"delta": {"type": "text_delta", "text": "ello frien"}}
```